A freelance developer had Claude build a tidy invoicing app, glanced at the clean interface, and nearly shipped it without asking a single question. Later he realized he had never mentioned how his client rounds totals.

Anthropic's AI Fluency Index (February 2026) describes this pitfall. In Claude.ai conversations where Claude produced artifacts, such as apps, code, documents or interactive tools, users became less evaluative than in non-artifact conversations. They were less likely to identify missing context (-5.2 percentage points), check facts (-3.7), or question the model's reasoning by asking it to explain its rationale (-3.1). Anthropic offers several possible explanations, including that finished-looking work gets treated as finished, or that users test elsewhere, outside the chat. Its advice is to pause on polished output and ask whether it is accurate, whether anything is missing, and whether the reasoning holds up.